**Q: I assumed keys in `OTEL_RESOURCE_ATTRIBUTES` stay at the resource level. So why are they showing up on every metric datapoint Claude Code sends?**

By default, Claude Code also puts them there. The environment variable `OTEL_METRICS_INCLUDE_RESOURCE_ATTRIBUTES` starts out as `true`, and with that value the keys you declare in `OTEL_RESOURCE_ATTRIBUTES` are included as attributes on metric datapoints and on events. It is one of Claude Code's OpenTelemetry cardinality controls, so you can override it when you don't want those keys on your datapoints:

```bash
export OTEL_METRICS_INCLUDE_RESOURCE_ATTRIBUTES=false
```

Leaving the default in place is useful when your metrics backend doesn't show resource attributes, because the keys you declare then remain visible on the datapoints themselves.